**Q: When my MCP client fetches a prompt, I assume I get a raw template string that I have to turn into a conversation before Claude can use it. Is that right?**

No, that conversion isn't needed. What a Model Context Protocol (MCP) client gets from `get_prompt` is a set of messages, and those messages already form a conversation that is ready to be fed directly into Claude. In a Python client the method looks like this:

```python
async def get_prompt(self, prompt_name, args: dict[str, str]):
    result = await self.session().get_prompt(prompt_name, args)
    return result.messages
```

By the time `result.messages` reaches your code, the server has generated the complete prompt with your argument values in place. The client's next step is to send those messages to Claude.